**Code review: a Python keep-alive loop for the Claude API prompt cache**

The pull request adds a background loop to a support agent that waits on human replies. A keep-alive is a request with `max_tokens: 0` on the unchanged prefix, sent to keep the 5-minute prompt cache warm. Here `send` is the app's own HTTP helper and `prefix_body` is the request body that holds the cached prefix.

```python
while paused():
    try:
        send({**prefix_body, "max_tokens": 0}, wait_seconds=30)
    except Exception:
        pass
    time.sleep(240)
```

**Comment 1: the timer starts too late.** The sleep begins after the call returns. The pattern Anthropic measured sends a request every 4 minutes, timed from the previous request's start. The `max_tokens: 0` value is right: on Claude Fable 5.1 on August 26, 2026, each answered keep-alive refreshed the cache and its response reported no output tokens.

**Comment 2: refusals are swallowed.** Rate limits can refuse a keep-alive. In the Claude Fable 5.1 test with 45-minute pauses, sessions that sent each keep-alive once lost requests that way, and the published cost came from sessions that resent any refused request within two seconds.

**Comment 3: a timeout is dropped too.** Anthropic's Claude Fable 5.2 test client also waited 30 seconds and never retried. It abandoned 3 of 886 keep-alives, and each time the cache expired and the next keep-alive wrote the prefix again.

**Comment 4: check how long the pauses last.** At 45 minutes, the 1-hour cache beat this loop. Per 5-issue triage session it cost $0.59 USD on Claude Fable 5.1, against $0.71 USD for keep-alive and $1.68 USD for the plain 5-minute cache. On Claude Fable 5.2 the same three figures were $0.53, $0.65, and $1.43 USD. Those keep-alive figures exclude sessions that lost requests; counting the two affected Claude Fable 5.2 sessions gives $0.73 USD, $0.20 USD above the 1-hour cache.